**A contractor needs to look around our Claude Platform on AWS setup. I was going to attach `AnthropicReadOnlyAccess` since it can't change anything. What would they actually see?**

They would see a great deal. The policy's `Get*` and `List*` wildcards open actual content in every workspace: file contents, skill contents, batch results, session conversation history and memory store contents.

Settings and records are readable too. These include each agent and environment, every user profile in the account, the organization's usage and cost data, and, if the Compliance API is on, the organization's Activity Feed. `AnthropicInferenceAccess` and `AnthropicLimitedAccess` carry the same wildcards and expose the same things. For a smaller view, give the contractor a custom policy that lists only the actions required.